**The agent server in the Claude Cookbook's "Hosting your agent" recipe validates session IDs, so that keeps strangers out, right?**

No. `hosting/server.py`, the Python FastAPI app that fronts the Claude Agent SDK research agent, checks only that the `session_id` in `POST /sessions/{session_id}/messages` has a valid format. After that check it trusts the caller. It performs no authentication, and its docstring states this prominently.

In this design auth belongs to the gateway, the component between the caller and the agent container. Tier 3 of the recipe, the Kubernetes deployment, shows where it is placed. Treat the format check as input validation only, and put a gateway in front of the server whenever callers need to be authenticated.